Raj wants a small desktop widget that tells him how his background Claude jobs are doing. Poking around his home directory, he finds `~/.claude/jobs/` and starts writing a Python script to parse whatever is in there.

Claude Code offers a proper route for this. To read background session state from a script or another program, use the `--json` flag on the agent view command instead of the files under `~/.claude/jobs/`:

```bash
claude agents --json
```

Agent view is the screen that plain `claude agents` opens to show people what's running, what needs input and what's done. It is in research preview. Raj changes his script so that it runs `claude agents --json` and reads session state from that command, and he drops the code that opened the files.